A release coordinator at a logistics company notices that her pipeline runs its scripts in minutes, then stalls for hours whenever a build breaks and someone has to work out why. Anthropic's "AI-native SDLC playbook" (Louis Claxton, August 21, 2026), a guide to the software development lifecycle, describes her situation as the traditional pipeline: deterministic scripts run, while judgment steps such as triaging a flaky test, writing the changelog or diagnosing a broken build wait for a human.

Its answer is the CI/CD integration and deployment play in Stage 5: Deploy, which has four parts. Run Claude Code non-interactively inside the CI/CD pipeline. Sandbox the execution so long-running agents run safely. Expose deployment through MCP integrations. Rehearse the rollback paths before the agent ever needs them. Claude then handles the judgment steps, inside gates the organization defines per environment.